**Q: We're deploying Claude Desktop on a third-party (3P) setup and want staff to reach GitHub and Outlook. What server infrastructure do I need to stand up for the MCP connectors?**

None, if you use the built-in connectors. Claude Desktop on 3P ships copies of some MCP servers inside the app itself, and both GitHub and Microsoft 365 are among them. You have nothing to install or host. Your part as the administrator is to deploy an entry in the `managedMcpServers` setting of your managed configuration. That entry activates the bundled server, and the app runs it on each user's device. Each built-in server does require a Claude Desktop version that includes it, so check that your devices are current enough.